Claude Code workspace limits go through a separate check on the Claude API. A spend limit that an organization sets for itself normally ends in HTTP 400 with the error type `invalid_request_error`. When Claude Code requests go over the Claude Code workspace's limit, they can instead receive a 429 response that includes a `retry-after` header, which gives a number of seconds to wait before retrying.